A person who contributes to the Anthropic Terraform project takes on no expected duty to support that work afterward. Support is a choice, given only as far as the contributor wishes, and it can be free, paid, or withheld entirely. This term comes from section 6 (Support and Warranties) of the project's Individual Contributor License Agreement v2.2, kept as CLA.md in the GitHub repository anthropics/terraform-provider-anthropic.